**Am I right that design-space-explore won't create a brand-new part from a description?**

Yes, that is correct. The design-space-explore skill in the Claude for Manufacturing plugin does not design from scratch. It starts from a model the engineer already has in Autodesk Fusion and generates variants of that model by changing its parameters. The skill gives its reason for the restriction: working only from an existing model "is what makes the output trustworthy and reviewable rather than a pile of new geometry nobody asked for." An engineer with no base model yet has nothing for this skill to work on, and would need to build one first.